The director of a core facility is planning which of her benches could feed a common data format first. She wants to know what kinds of equipment already have dedicated, optimized parsers.

The supported-instruments reference of the instrument-data-to-allotrope skill, in Anthropic's Bio-Research plugin, sorts the instruments with native parsers in the allotropy library into nine categories: cell counting, UV-Vis spectrophotometry, plate readers, ELISA/immunoassay, qPCR/PCR, chromatography (HPLC, LC), electrophoresis, flow cytometry and solution analysis. Each instrument appears with its Vendor enum value, the identifier that names it in allotropy code, and its file types. The Waters Empower entry under chromatography, for example, reads `WATERS_EMPOWER` and .xml. The director can go through the categories bench by bench, find each instrument and note the identifier and the export format it pairs with.